**Q: Zoom On-Behalf-Of token: which endpoint, which scope?**

The required OAuth scope is `user:read:token`. The bot-authentication reference in the partner-built Zoom plugin describes two steps. First obtain an OAuth access token, the same way as for a ZAK (Zoom Access Key) token. Then request the OBF (On-Behalf-Of) token for the meeting, sending the access token as a bearer credential:

```bash
curl -X GET "https://api.zoom.us/v2/users/me/token?type=onbehalf&meeting_id={meeting_id}" \
  -H "Authorization: Bearer {access_token}"
```

Zoom answers with JSON whose `token` field holds the OBF token:

```json
{
  "token": "eyJ0eXAiOiJKV1QiLCJhbGciOiJIUzI1NiJ9..."
}
```

The resulting token applies only to the meeting ID named in the request.